Enterprise Frontier Safeguards (EFS, in beta) has general documentation pages on storage, keys, Transcripts, and Safety Cases, and those pages describe the Claude Console. A customer running EFS on Google Cloud's Agent Platform is therefore directed elsewhere for these four topics. The Anthropic account team is the place to ask how each of them works on Agent Platform.